Starting Claude Code interactively in a folder that hasn't been trusted yet brings up a question about trusting it, called the workspace trust dialog. A separate approval prompt covers the Model Context Protocol (MCP) servers listed in the project's `.mcp.json`, although certain sessions skip that one. Both prompts are absent from a `-p` session, so neither check happens there.